**Custom retention of one year plus HIPAA readiness: which wins?**

*Asking about how far back local session transcripts go.*

Thirty days. When a Claude Enterprise organization has HIPAA readiness enabled, the Compliance API's captured local session content (conversations from products on users' machines, such as Claude Code) is stored for 30 days from capture. The 6-year default used elsewhere does not apply.

The organization's custom conversation retention period takes over only if it is shorter than 30 days. A 14-day period would therefore govern, while your one-year period leaves the limit at 30 days. This differs from organizations without HIPAA readiness, where a finite custom period set for chats or for all data replaces the default even when it is longer.